A virtual event, a remote collaboration session for industrial engineers, and a simulation for training or education are the three cases in which a Zoom meeting is pictured running inside an Unreal application. They appear as Scenario 1, Scenario 2 and Scenario 3 under the heading "Unreal High-Level Scenarios" in the Unreal Meeting SDK skill of the partner-built Zoom plugin, which lives in the anthropics/knowledge-work-plugins repository on GitHub.